**Zero data retention on a Workspace in the Anthropic C# SDK**

Zero data retention has its own value in the Workspace type of the Anthropic C# SDK. A C# developer working with Workspaces through the Claude API finds it in the `safeguards_storage` field, where it is spelled `none`. The value was introduced on 2026-12-18, and the SDK release that brought it was 13.23.0.